**One Anthropic Java client with its own tracer provider and content mode**

Per-client tracing configuration in the Anthropic Java SDK uses three builders nested inside each other: one for the client, one for the OpenTelemetry options, and one for the traces options. Each ends in its own `build()`. The middle builder receives the tracer provider, and the innermost receives the content mode, here `OpenTelemetryContentMode.CONTENT`. Both inner builders are derived from `OpenTelemetryOptions.fromEnv()`, which keeps the options read by `fromEnv()`.

```java
var envOptions = OpenTelemetryOptions.fromEnv();
var traces = envOptions.traces().toBuilder()
    .contentMode(OpenTelemetryContentMode.CONTENT)
    .build();
var client = AnthropicOkHttpClient.builder()
    .fromEnv()
    .openTelemetry(envOptions.toBuilder()
        .tracerProvider(tracerProvider)
        .traces(traces)
        .build())
    .build();
```